**Before I roll this out, I'd like to know what my users will actually see. When a Microsoft 365 tool is blocked, does Claude try it and hit an error?**

No, the tool isn't there to try. When an administrator sets a remote Microsoft 365 connector tool to `"blocked"` in `toolPolicy` (the per-tool setting in the connector's `managedMcpServers` entry), Claude Desktop on 3P removes that tool from Claude's session. In connector settings, users see the tool marked as blocked by your organization.

Revoking a write scope in Microsoft Entra behaves differently: the write tools keep appearing in Claude Desktop, and calls to them fail. A block hides the tool on that device but doesn't alter the Entra scopes, so the user could still write from a device that lacks it.